**Air-gapped issuers and manual key upkeep**

In an air-gapped environment, or a self-managed Kubernetes cluster whose issuer URL is cluster-internal, Anthropic has no endpoint to fetch keys from. Claude Platform's Workload Identity Federation lets you provide the JWK objects yourself, taking only the JWKS document's `keys` array. No outbound call happens, and `issuer_url` is just compared with the JWT's `iss`. Teams wanting explicit control over rotation can choose this too. The cost is upkeep, since each signing key rotation breaks all exchanges until the issuer configuration holds the new JWKS. The mode is `inline`:

```json
{ "type": "inline", "keys": [...] }
```